Mods, the code that plugins use to extend Claude Code, can report their own records to the OpenTelemetry collector that the user runs. Any mod has been able to do so since Claude Code 2.1.333. Someone looking for those records in the collector finds them under the name `claude_code.plugin_event`.